**Q: In Claude Code on the web, the cloud sessions that Claude starts for me get a 1M auto-compact window, right?**

That was the earlier figure. Claude Code 2.1.361 (January 6, 2027) changed Claude Code on the web so that most new cloud sessions that Claude starts use the same auto-compact window as your own session. On auto, that window is 400K, where it was previously 1M.

The change applied to most of these new sessions, not all of them. To change the window, run this command:

```
/autocompact
```